Tools that write data or destroy it have no place in an assistant meant only to read, and they also need holding back when a human should confirm each state change first. For a remote Model Context Protocol (MCP) server attached through the Claude Messages API's MCP connector (beta), the recommendation is to disable those tools by name and let everything else remain enabled:

```json
{
  "type": "mcp_toolset",
  "mcp_server_name": "google-calendar-mcp",
  "configs": {
    "delete_all_events": {"enabled": false},
    "share_calendar_publicly": {"enabled": false}
  }
}
```

No `default_config` appears, because `enabled` already defaults to `true`. This arrangement is called a denylist.